`incident-init` is an automatic skill in Anthropic's claude-tag-oncall plugin. It runs once per channel, on Claude's first turn in a new incident or alerts channel, but not in a channel already set up as a team's monitoring channel. It loads the oncall memory (the shared notes saved during team setup), picks the owning team and posts one short "what's broken / what I can reach" message. If something was asked, it hands off to `incident-investigate`. The handoff happens immediately and unasked when the channel was plainly opened for a live outage; in any other case the skill waits to be asked.